Search words, filters, or a page path are what Claude passes along when it looks something up on academy.claude.com, while the card displaying an item makes requests for the pages, images, and exercise code it needs. The user's identity stays unknown and the conversation unseen, and no account or sign-in is required. That is the data flow described for the Claude Academy connector.